**Eight systems, 138 repositories, twelve days**

Twelve days was enough for a single analyst to review eight production systems spread across 138 repositories, work that would otherwise have needed several months and a larger team. The speed came with a caveat: a large set of candidate issues is produced quickly, but teams must still validate the findings, deduplicate systemic patterns and route each issue to the right owner. Both the figures and the caution, published by Anthropic in October 2026, come from Brad Medairy, Booz Allen's President of National Cybersecurity, speaking about Claude Mythos.